**Q: We switched our Claude Code self-hosted runners to Google's Agent Platform. Sessions just sit there with no reply and no error. If it were the firewall, wouldn't it fail right away?**

Not necessarily, so check your egress rules, the rules that control outbound traffic from sessions. When sessions can't reach the provider's endpoints, Claude Code can keep retrying for hours before the session shows an error.

Sessions that send model requests to Google Cloud's Agent Platform (formerly Vertex AI) or to Amazon Bedrock need that provider's endpoints allowed through your egress rules. Treat this as part of preparing the cloud account, alongside model access and the narrowly scoped policy or role. Self-hosted environments are in public beta on Team and Enterprise plans.